All local tests pass on the laptop of a developer who maintains Claude's access to a landscaping firm's job calendar. He set up the signing authority long ago and takes the passing tests as proof that the service still trusts it.

For an MCP tunnel in Claude Enterprise, the OpenSSL check of a server certificate compares only local files, so it says nothing about whether the certificate authority (CA) is active. He prints the SHA-256 fingerprint from the directory that holds `ca.crt`:

```bash
openssl x509 -in ca.crt -noout -fingerprint -sha256 | cut -d= -f2 | tr -d : | tr A-F a-f
```

An Owner then finds it under **Certificates** on the tunnel's page. A CA that was never added gets added, and a revoked or expired one gets replaced. This step can be skipped only when the CA was added earlier in the same task.